**Worked example: auditing the model strings in a service configuration**

Five services share one configuration file for their Claude API calls. The organization that runs them is not a verified organization.

```yaml
summarizer: claude-opus-4-6
planner: claude-opus-5-5
tagger: claude-haiku-4-5-20251001
researcher: claude-mythos-5-1
reviewer: claude-opus-4-7
```

The audit checks each string against the current Claude models.

**summarizer and reviewer.** Both pass. Claude Opus 4.6 and Claude Opus 4.7 are Active, along with Claude Opus 4.8 (`claude-opus-4-8`), the third Opus 4-series model among the current ones. Each offers 1M tokens of context and 128K of output.

**planner.** This passes too. Claude Opus 5.5 is one of three Active Opus 5-series models, next to Claude Opus 5.6 (`claude-opus-5-6`) and Claude Opus 5 (`claude-opus-5`). The limits are again 1M context and 128K max output.

**tagger.** The string is real: it is the dated full ID of Claude Haiku 4.5, the only one of the 18 current models that has such an ID. The guidance is to use an alias wherever one is available, so the entry changes to `claude-haiku-4-5`.

**researcher.** The spelling is correct, but access is the problem. Claude Mythos 5.1 is Active for verified organizations only, and the same condition applies to Claude Mythos 5.2 (`claude-mythos-5-2`) and Claude Mythos 5 (`claude-mythos-5`), so another Mythos version would not help. The team moves this service to `claude-opus-5-6`. Its token budgets stay as they were, because all three Mythos models have the same 1M context window and 128K max output as Claude Opus 5.6.

Two lines change:

```yaml
tagger: claude-haiku-4-5
researcher: claude-opus-5-6
```